Every coffee order in a Ruby café ordering bot needs a drink name, while the cup size can be left out and has only two valid choices. The developer wants those rules stated where Claude can see them.

In the Claude Ruby SDK's beta tool runner, a tool's typed input schema is a subclass of `Anthropic::BaseModel`. Each field is declared with `required` or `optional`, followed by its name, a type and a `doc:` description. A fixed set of values is written with `Anthropic::InputSchema::EnumOf[...]`, as in `optional :unit, Anthropic::InputSchema::EnumOf["celsius", "fahrenheit"], doc: "Temperature unit"`.

```ruby
class OrderDrinkInput < Anthropic::BaseModel
  required :drink, String, doc: "Name of the drink"
  optional :cup, Anthropic::InputSchema::EnumOf["small", "large"],
           doc: "Cup size"
end
```

The tool itself, a subclass of `Anthropic::BaseTool`, refers to the class with `input_schema OrderDrinkInput`, and the SDK converts it to JSON schema.